Tomasz maintains a Ruby agent that combs through a company wiki. Its conversations grow very long, so he wrote code that asks for a recap and then swaps old messages for it by hand.

The `compact-2026-09-04` beta covers this and leaves the timing to him. A request with the `compaction` param returns a single `compaction` block, which then replaces the messages it summarizes. In the Anthropic Ruby SDK's beta tool runner, the helper that loops through tool calls, `#compact_before_next_turn` does that work for him. The runner does not add the beta itself, so he has to pass it:

```ruby
runner = client.beta.messages.tool_runner(
  model: "claude-sonnet-5-6",
  max_tokens: 1024,
  betas: ["compact-2026-09-04"],
  messages: [{role: "user", content: "Find every page that mentions rate limits."}],
  tools: [search_docs]
)

runner.compact_before_next_turn
```

In practice he makes that last call at whatever point in the run he wants the summary.